Activity Feed polling on a schedule has to fit within the Compliance API's shared limit of 600 requests per minute per parent organization. The rate to budget is the aggregate one, summed over all keys, all linked organizations and all concurrent workers, and it stays below that limit. During a run, the client watches the `anthropic-ratelimit-requests-remaining` response header, which gives the budget left in the current window, and slows down before the limit is reached.